An engineer at a hotel group is adapting a back-office assistant, and his listings call their price a nightly rate. He expects large rate changes to hit the same guardrail that limits price changes in a shop, and wants to be sure before launch.

In Anthropic's commerce-agents repository that check depends on configuration. If a domain's price field has another name, such as a nightly rate or a fare, that name must be added to `price_bearing_fields` on the merchant config. Otherwise the price cap is not checked for that field. So he adds the name of his rate field to `price_bearing_fields`. A team selling travel tickets would do the same with the field that holds its fare.